In the MCP connector, the Claude Messages API beta (`mcp-client-2025-11-20`) for calling tools on remote MCP servers, `mcp_servers` never works alone. It defines the connections, and `tools` must carry an `mcp_toolset` entry whose `mcp_server_name` matches a server's `name`. Each server is referenced by exactly one toolset, and a missing toolset entry is rejected as a validation error. Python arguments for two servers:

```python
mcp_servers=[
    {"type": "url", "url": "<server URL>", "name": "docs"},
    {"type": "url", "url": "<server URL>", "name": "tickets"},
],
tools=[
    {"type": "mcp_toolset", "mcp_server_name": "docs"},
    {"type": "mcp_toolset", "mcp_server_name": "tickets"},
],
```